**Q: Cases, transcripts shows a bucket I didn't pick for our EFS workspace. Should I fix that myself?**

Contact your Anthropic account team, and do so before you send real traffic. For Enterprise Frontier Safeguards (EFS, in beta) on Claude Platform on AWS, select the workspace on the Claude Console Workspaces page (platform.claude.com/settings/workspaces). **Cases, transcripts** under **Data retention** should show the bucket selected under **Safety Case and Transcript storage**, where Anthropic sends Transcripts and Safety Cases for your team to read.

A different bucket or a missing entry both go to the account team. You can fix one state yourself: if it reads **Not copied to your storage**, select your bucket under **Safety Case and Transcript storage** on the workspace's Data retention page and click **Save**.